**Worked example: a reporting job on Claude Models on Google Cloud (Anthropic managed)**

An engineer wants a weekly report on costs, rate limits and Claude Code adoption, and has to check each need against the Admin API endpoints callable on this platform. Calls use the organization-level base URL and the platform's credentials.

**Costs and usage.** The Usage and Cost Analytics API, in beta, is callable at `/v1/organizations/analytics/usage` and `/v1/organizations/analytics/cost`. From the legacy Usage and Cost API, the usage endpoint `/v1/organizations/usage_report/messages` is also listed. The engineer takes cost figures from the analytics cost endpoint.

**Rate limits.** In general, the Rate Limits API both reads organization and workspace limits and sets workspace limits. On Google Cloud, the listed endpoints are the two reads, which is all a report needs:

```
GET /v1/organizations/rate_limits
GET /v1/organizations/workspaces/{workspace_id}/rate_limits
```

To walk through workspaces, the job uses the list operation on `/v1/organizations/workspaces`, which also supports create, get, update and archive.

**Claude Code adoption.** The Claude Code Analytics API is the one that tracks developer productivity and adoption of Claude Code. It doesn't appear among the endpoints listed for this platform, so the engineer drops that item.

**Remaining endpoints.** Two more groups are callable, though this job skips them. `/v1/organizations/external_keys` handles create, get, list, update and delete for customer-managed encryption keys (CMEK). The telemetry destinations API sends OpenTelemetry traces to an observability platform.